**Tracing works on my laptop, but the deployed container exports no Anthropic SDK spans whatsoever. Same code. Ideas?**

Compare the two environments on three points.

Start with the environment variable `ANTHROPIC_OPEN_TELEMETRY`. A value of `false` turns the SDK's OpenTelemetry spans off.

Next, the install. The tracing setup calls for the latest Anthropic SDK, which in Python means `pip install --upgrade anthropic`, plus `pip install opentelemetry-sdk` if the application doesn't use the OpenTelemetry SDK yet. Confirm that the image was built that way.

Last, startup order. The tracer provider, which creates spans and hands them to your exporter, must be registered before the first call you want traced. In Python that is `trace.set_tracer_provider(provider)` ahead of `client.messages.create(...)`.